`compact-2026-09-04` and `inline-tools-2026-09-15` are two newer Claude API betas that matter for preserved thinking, where editing the conversation before a thinking block fails the prefix check. The first is on-demand compaction, and the second is defining a tool inside a message. Each one supplies an append-only form for a kind of change to the conversation that has no such form without the beta.